**Making a new service account or seeing the existing ones**

To add a service account to an organization through the Claude API, or to see which service accounts exist, a caller sends a request to one shared path and picks the method. Reading the list is a **GET** and creating an account is a **POST**, each aimed at `/v1/organizations/service_accounts`. An Admin API key will not authorize these requests; they need an `org:admin`-scoped OAuth access token. The reference names the operations List Service Accounts and Create Service Account.